With a context window of 1M tokens, ordinary work in Claude Code takes a long time to fill a quarter of the space. A forecast that shows ☀ Clear whenever usage is under 25% will therefore sit on that icon for a long stretch. This happens with the Token Weather mod, which draws context use as weather above the prompt, and its README describes the reading as accurate.